A small architecture practice has four people who each use AI tools, and every morning one of them has to re-explain to a fresh chat which window supplier the team chose last week. They want one shared place that all of their assistants can consult and add to.

Dazzer, a plugin listed in the Claude plugin marketplace, is built for this. Its listing describes it as "a memory you and your team's AI tools read from and save to." The plugin does two things. It connects the AI to Dazzer, where the user signs in with a Dazzer account, and it adds Dazzer's rules for using that memory in the form of skills. The practice would add the plugin with the listing's Add to Claude button and sign in to Dazzer, so that the team's AI tools read from and write to the same memory.